**Q: I assumed that to send through the Zoom Mail REST API I'd post JSON with separate fields for the recipient, subject and body. Is that how it works?**

That isn't the format. Emails sent through the Zoom Mail REST API must be RFC 2822 messages, base64 encoded. The example in the Zoom Mail reference of the partner-built Zoom plugin for Claude builds one string containing the headers, a blank line and the body, then encodes it with `btoa()`:

```javascript
function generateEmailMessage(from, to, subject, body) {
  const message = `From: ${from}\nTo: ${to}\nSubject: ${subject}\n\n${body}`;
  return btoa(message);  // Base64 encode
}
```

The encoded result is POSTed as JSON in a single `raw` field, `{ raw: encodedMessage }`. The request carries an `Authorization: Bearer` header with the access token and `Content-Type: application/json`.